At a game studio, a finance dashboard splits Claude costs by title, one project per game. Last month's figure for the racing game has dropped since the previous export, and the engineer wants to know whether the money disappeared or went elsewhere.

With the Usage and Cost Analytics API (beta, header `analytics-usage-cost-2026-08-24`), the organization's total helps to separate two causes of changed rows in a project report. The engineer compares last month's total now with the total saved earlier.

If the total is different too, usage and cost themselves were updated, which can happen later under the API's data freshness rules. The other cause is a move: some usage from before December 15, 2026 (UTC) can change projects. A move shifts amounts between project rows without altering what the organization spent overall, so it can't explain a changed total.